**Q: I assumed each Claude Enterprise seat came with some usage included. What exactly does the seat fee buy?**

On usage-based plans with the current Enterprise seat, the fee buys access and nothing more. Each person with a seat can use Claude on web, desktop and mobile, and also gets Claude Code and Cowork. No usage is bundled in: every token your team consumes is billed separately from the seat fee, at standard API rates. Those rates vary by model, and the current per-model prices are on Anthropic's API pricing page. One exception applies: with the US-only inference setting turned on, usage of Claude Opus 4.6, Claude Sonnet 4.6 and later models is billed at 1.1x standard API rates.